A museum's audio-guide team keeps changing the instructions for its exhibit-research helper, and nobody can say which combination of prompt and tools produced last week's scripts. The settings get pasted into whichever script someone happens to run.

In Claude Managed Agents, those settings belong in an Agent, an object stored at `/v1/agents`. It is persisted, so the definition outlives any single run, and it is versioned. The object defines the agent's capabilities and persona through five things: the model, the system prompt, the tools, the MCP servers and the skills. The team writes the helper's definition there instead of scattering it across scripts. Order matters, because the Agent has to exist before any session (a stateful interaction with the agent) can start. Each research run then refers to the stored Agent by its ID.